Who builds the ready-made tools that let a Claude application work with an outside service? Frequently the service provider does, by creating an official implementation that contains tools for its own services, though anyone is able to write one. These implementations are MCP Servers, part of the Model Context Protocol (MCP), and a developer's server connects to them in the role of MCP Client.